Nadia supports developers working in a large monorepo, one repository holding many projects. Three complaints arrived after they added language support to Claude Code: one person never gets error reports, another sees memory climbing, and a third is told valid imports are missing.

Each matches a known symptom of code intelligence plugins, which connect Claude Code to language servers:

* **Server doesn't start**: the **Errors** tab of `/plugin` shows `Executable not found in $PATH`, or Claude never reports diagnostics for the language.
* **High memory use**: memory rises while the server indexes the project.
* **False positives in a monorepo**: imports are flagged as unresolved although they resolve.

For the first, the error row names the binary to install, and Claude Code retries on the next matching edit. The plugins troubleshooting page covers all three under "Language server doesn't start, uses too much memory, or reports wrong diagnostics."